# Comparing `key` and `hold_key` in the Claude API Browser Toolset

The beta Messages reference for the Claude API defines two keyboard actions in its browser toolset, the group of tools whose calls carry `toolset_name: "browser"`. Both actions accept a single key or a chord, meaning a key pressed together with modifiers. They differ in how long the key stays down.

| | `key` | `hold_key` |
|---|---|---|
| Behavior | Presses a key or key chord | Holds a key or key chord down for a duration, then releases it |
| Input type | `BetaBrowserKeyInput` | `BetaBrowserHoldKeyInput` |
| Config override type | `BetaBrowserKeyConfig` | `BetaBrowserHoldKeyConfig` |

## Shared syntax

The notation is defined on the `key` action. A "+" joins modifiers to a key, so "ctrl+a" and "cmd+shift+p" each describe one chord. Common key names are supported, among them "Return", "Tab", "Escape" and "BackSpace". The `hold_key` action borrows this vocabulary: it uses the same key names and the same "+" chord syntax, so a chord is written identically for either action.

## Sequencing

A space has its own meaning in the `key` action, where it separates presses that happen in order. The string "Backspace Backspace Delete" therefore describes three presses, one after another, while "cmd+shift+p" describes three keys combined. The description of `hold_key` mentions only the key names and the "+" syntax.

## Configuration

Each of the two actions has its own object for config overrides. These follow a per-action pattern that also covers `hover` (`BetaBrowserHoverConfig`), `javascript_exec` (`BetaBrowserJavaScriptExecConfig`) and `left_click` (`BetaBrowserLeftClickConfig`).